**`reply_mode` can move from `null` to a value between reads**

`reply_mode` in the Claude Tag API (beta, Claude Enterprise organizations only) describes how Claude participates in a Slack channel. It can read `null` while a mode is in force: a person may have chosen one in Slack that isn't stored, for example before the channel was set up. That choice continues to apply. A later read can then return the chosen mode where `null` appeared earlier.